**MCP server returned `401`. Will another message fix it?**

*I keep pinging my session on self-hosted Claude Managed Agents because I read that failed MCP connections get retried. The tools never return.*

More messages may not help. The server retries most failed MCP connections on each turn, but there are some failures that it never retries. Once you have corrected the connection or authentication problem and sent one message, tools that are still missing mean that it's time to start a new session. For a `401` error there is one more requirement: give the new session a vault that holds the MCP server's credential.